An engineer on an internal code-review bot wants Claude's suggested patches to stream in piece by piece, since large patches currently arrive after a long silence. The bot's client is configured with a custom `base_url` that someone set up last year, and nobody on the team remembers whether it leads to a company gateway.

The Claude API tool field `eager_input_streaming: true` addresses the silence: it stops the API from buffering that tool's input, so fragments arrive as Claude generates them. The custom address is the complication. Any proxy or gateway placed in front of the Claude API may reject the field.

For code that points at a custom `base_url`, the safe setting is to leave `eager_input_streaming` off the tool. The engineer should add it only after confirming that the upstream behind that address is the real API.